Failed-upload responses from the Claude Plugins API (Create a plugin, Create a version) fall into four groups by whether the files were stored:

| Response | Stored? |
| --- | --- |
| `400`, `401`, `403`, `413`, `429` | No |
| `404`, `409` | Almost never |
| `503` with `error_code: "registration_pending"` | Yes |
| Any other `5xx`, or no response | Possibly |

Each row describes one request. An SDK call with automatic retries can send several, so an earlier attempt may have had a different outcome.